**Q: One of our TRES Finance rollup rules has been around a while and I'd like to see its output. How do I pull the entries it created?**

Query sub-transactions by the two rollup types together with the rule's id. The tres-rollup-rules skill in the TRES Finance plugin for Claude Code uses this shape:

```graphql
subTransaction(type_In: ["rollup","rollup_fee"], typeId: "<rule_id>")
```

Replace `<rule_id>` with the id of the rule you want to inspect. Keep both arguments, because `typeId` only means the rollup rule id when it is paired with a rollup `type`. The values `"rollup"` and `"rollup_fee"` are lowercase, as the `type_In` filter expects, and they select the sub-transactions that the rule produced.